A junior developer named Kwame was asked to look up the deploy bot in the Claude API. He only knows it as `ci-deploy-bot` and was about to paste that name into the request URL.

The Get Service Account endpoint of the Claude API retrieves a service account, a named non-human identity in the organization, by its ID rather than by the name. Service account IDs begin with `svac_`, as in `svac_01SDCCSbTxrXDpWc1phhtcfK`. The ID goes into the string path parameter `service_account_id` of `GET /v1/organizations/service_accounts/{service_account_id}`, so the path becomes:

```
GET /v1/organizations/service_accounts/svac_01SDCCSbTxrXDpWc1phhtcfK
```

Kwame therefore needs the value that starts with `svac_` before he can make the call. He also needs an OAuth access token with the `org:admin` scope, from `ant auth login --scope org:admin` or a workload identity federation rule; an Admin API key will not be accepted.